A small team built Claude Design, the design tool that Anthropic describes as shipping work in a user's own brand, from the initial prompt through to production. How the team did it was the subject of a Code with Claude session, which has a recording. That session's title was "Designing with Claude: from prompt to production".